**Q: Claude Platform on AWS and Amazon Bedrock are both "AWS", so do they follow the same rules for the smallest cacheable prompt?**

A: Treat them separately. Claude Platform on AWS shares each model's minimum cacheable prompt length with the Claude API, Claude Models on Google Cloud (Google managed) and Claude in Microsoft Foundry: wherever a model is available on those four, its minimum is the same. Amazon Bedrock (`bedrock-mantle`) is operated by AWS and has its own prompt caching documentation. Consult it for three things: the minimums, the failure behavior and the usage field names. Code that checks prompt length or parses cache usage should be verified against the Bedrock documentation before you point it at Bedrock.